**Q: A coworker keeps telling me to try Claude Code. Is it a website I paste code into, or something else?**

It's something else. Claude Code is a terminal-based coding assistant, which means it runs directly in your command line. Once it's installed, you have Claude available right in your terminal, ready to help with whatever coding task or project you're working on.

You start it by typing one command:

```
claude
```

From there you work with Claude in a conversation. Claude Code can search, read and edit the files in your project and run commands from that conversation, so the help happens in the command line where you're already working.